`--append-subagent-system-prompt` and its file form, `--append-subagent-system-prompt-file`, conflict in Claude Code. Passing both in one `claude` invocation makes the command exit with code 1 instead of starting the session:

```text
Error: Cannot use both --append-subagent-system-prompt and --append-subagent-system-prompt-file. Please use only one.
```

Keep one form of the flag and drop the other. If you want a fixed prompt file combined with per-run text, merge that text into the file before launching rather than supplying both flags.